When a Zoom integration has to process real-time audio, video, chat, transcripts, screen share, or contact-center voice streams, the partner-built Zoom plugin for Claude has a reference skill for the job, meant for use once routing has landed on a live-media workflow. The skill covers Zoom Realtime Media Streams, abbreviated RTMS, and is named `zoom-rtms`. Its file sits at `partner-built/zoom-plugin/skills/rtms/SKILL.md` in the anthropics/knowledge-work-plugins repository on GitHub.